**Migration memo: getting a Python service ready for workflow runs**

*Goal.* Our service creates agents on Claude Managed Agents (beta) and is still on a 0.x Python SDK. We want dynamic workflows, in which an agent writes a workflow and runs many agents in parallel over a large job. That requires the `multiagent_20261001` block.

*Preferred route: upgrade.* Python gains typed support at 1.13.0, so we move to that version or a later one. The release that adds the feature brings `BetaManagedAgentsMultiagent20261001Params` for the block (TypeScript uses the same name) and types for all `workflow_run.*` events. Our code adopts them as they are:

```python
agent = client.beta.agents.create(
    name="Changelog Auditor",
    model="claude-opus-5-6",
    system="You audit changelogs. When you're asked to check a whole repository, start a workflow run. Check one or two files yourself, without a run.",
    multiagent={"type": "multiagent_20261001", "workflows": {"type": "enabled"}},
)
```

*Fallback route.* Should the upgrade be declined, we build the request with cURL or the `ant` command-line tool and leave a note to upgrade. The same fallback holds for any case where no SDK release has the types yet.

*Rejected route.* We will not cast the block or the events, and we will not mute the type checker, to push them through the old SDK.

*Work we can drop from the estimate.* The ticket "write a client function that launches a run" is closed, because no API call starts one on any SDK version. The service sends a `user.message` describing the work. Writing the workflow, and judging whether to start a run, is the agent's job.